A biotech company's developer has a script that pulls Claude organization events without trouble. He extends it to list chats and files using the same `sk-ant-admin01-...` credential, and the new calls come back 403 Forbidden.

That credential is a Console Admin API key, and its Compliance API reach is narrow. It can cover the Activity Feed, through `read:compliance_activities`, and Safety Cases and Safety Notices. An endpoint that needs any other scope answers with 403 Forbidden. Reading chats and files requires `read:compliance_user_data`, which this key type cannot carry.

The right credential is a Compliance Access Key (`sk-ant-api01-...`) with `read:compliance_user_data`, created in claude.ai by the primary owner or an organization owner. Such keys are available only to organizations in a Claude Enterprise tenant, so a standalone Claude Console organization cannot get one.